`--norc` is the bash flag that `run_bash`, the local shell runner in Anthropic's orchestration mode example (Claude API, Python SDK, `claude-opus-5-6`), uses to skip `~/.bashrc`. That file could export API credentials again right after `env -u` removed `ANTHROPIC_API_KEY` and `ANTHROPIC_AUTH_TOKEN`.

```python
without_keys = ["env", "-u", "ANTHROPIC_API_KEY", "-u", "ANTHROPIC_AUTH_TOKEN"]
proc = subprocess.run(
    [*without_keys, "bash", "--norc", "-c", command],
    cwd=WORK_DIR,
    capture_output=True,
    text=True,
    errors="replace",
    timeout=BASH_TIMEOUT_SECONDS,
)
```

Neither step sandboxes the model-requested command, and the function is labeled example code only.